"Learning the basics" is the first part of Claude Academy's "How AI works" collection, and it holds three entries. "What happens when you talk to AI?" is a video that walks through what goes on under the hood during the moment when an AI appears to be "thinking." The other two entries are "Can you trust what AI tells you?" and "What does AI know about me?".